`forceLoginMethod` and `forceLoginGatewayUrl`, two keys in Claude Code's managed settings, affect more than the Code sessions inside Claude Desktop. When an administrator removes both while migrating Claude Desktop from a cloud provider to Claude Enterprise, Claude Code in a terminal stops using the Claude apps gateway as well, and it asks users to sign in again. The change isn't limited to people who switched to Claude Enterprise. It also reaches users who keep working with the cloud provider.